The response field `agent` (`Agent` in C# and Go) reports what an overridden Claude Managed Agents (beta) session really runs with. After a create request that used `agent_with_overrides`, the object reflects the configuration with the overrides already applied. Its `id` and `version` (`ID` and `Version` in C# and Go) continue to identify the base agent and the version that the overrides were applied to, which lets a developer trace the session to its origin.